**Q: I'm new to this and about to try the campaign-plan skill from Anthropic's Marketing plugin. What should I have ready, and what happens if I leave something out?**

A: Have three things ready. The first is the campaign goal, such as driving signups, increasing awareness, launching a product, generating leads, or re-engaging churned users. The second is the target audience. The third is the timeline, including any fixed dates like a launch date, an event date, or a seasonal deadline. If these are not provided, the campaign-plan skill tells Claude to ask for them before proceeding.

You can also supply optional context: the product or service being promoted, key differentiators, previous campaign performance, brand guidelines, and geographic focus.